A bakery owner asks Claude to look over her online ads, but she has never linked her ad account to anything. She half expects to be told that not much can be done.

Under the ad-manager skill in Anthropic's Small Business plugin, Claude is told not to answer this way:

```
I can't access your ad account, so I can only do a limited review.
```

The skill models an opening that states the missing connector plainly and presents the export as equal:

```
No ad connector on this account, so we'll work from your export — same
analysis either way.
```

An ad connector links Claude to the ads account; without one, the owner exports her data as a CSV file. The skill insists on this framing because most owners will not have a connector, and an apologetic tone would fail most of its users.